A graduate student writing about insurance technology wants to know who operates the software that carriers depend on every day, and how much money passes through it. One company's scale is laid out in Anthropic's customer case study on DXC Technology. The case study says DXC runs the core systems behind the global insurance industry. It counts 1,100 customers, a group that ranges from carriers to brokers and third-party administrators, and says they run billions of policies on DXC's platforms. Those platforms touch between five and seven trillion dollars in annual premiums. Carriers worldwide use them to underwrite, to service their books and to settle claims. The student can cite these numbers as figures from Anthropic's case study, which presents DXC as a large North American company in the insurance industry that builds on the Claude Platform.